**On a mounted GitHub repo in Claude Managed Agents I was about to write `"branch": "feature-branch"`. Is that the right key?**

The field you want is `checkout`, and its value is an object with a `type` and a `name`. It belongs inside the `github_repository` entry of the session's `resources` array:

```json
{
  "type": "github_repository",
  "url": "https://github.com/owner/repo",
  "mount_path": "/workspace/repo",
  "authorization_token": "ghp_...",
  "checkout": { "type": "branch", "name": "feature-branch" }
}
```

`"type": "branch"` states that you are checking out a branch, and `name` says which one, so replace `feature-branch` with your own. This entry is part of the `POST https://api.anthropic.com/v1/sessions` body, which under the Managed Agents beta is sent with `anthropic-beta: managed-agents-2026-04-01`.